**A custom executor is set, yet some async Java code never runs on it**

After passing an executor to `completionExecutor`, a developer may notice that certain code still executes elsewhere. In the Anthropic Java SDK this is expected for two categories. Code that handles the chunks of an asynchronous Claude API stream belongs to the `streamHandlerExecutor`. Callbacks registered through future methods carrying the `Async` suffix, `thenApplyAsync` for instance, skip the client's completion executor as well. The `completionExecutor` method is available in the latest version of the Java SDK.